**Decision guide: what the merchant agent stages for a pricing request**

This guide follows the pricing-promotions skill of the merchant agent in Anthropic's `anthropics/commerce-agents` repository, where every merchant write is staged until a person approves it. The skill has Claude work from the operator's stated goal (clear a slow line, lift margin, hold volume, fill particular dates) and propose the smallest move that plausibly meets it. Where a shorter window, a narrower scope or holding the price fits, those options come first. Effects are stated as expectations, drawn from `demand_signal` or pace figures.

**If the move applies only to particular dates or nights,** the tool is `stage_promotion`, and that holds for a price lift too.

**If the base price should change from now on,** the tool is `stage_price_update`.

**If the operator directed a move but has no dates yet,** Claude stages a price update now, records the assumption in its note, and offers to convert it into a date-bound promotion when dates arrive.

**If a promotion was requested on named listings,** it is staged this turn. Missing depth or dates are filled with the smallest depth meeting the goal and the nearest window fitting the operator's words. Claude names both, plus any reservation such as thin stock.

**If the discount is open-ended or storewide,** Claude raises it as a question.

**If a permanent move exceeds `max_price_delta_pct`,** Claude offers a date-bound promotion, since promotions end, and does not stage it unasked. That movement cap is one guardrail, alongside the promotion depth cap, the per-change item cap and protected fields such as a regulated fee.

**If the operator has not picked a recommended rate,** it goes out as figures in `present_metrics`, with the drivers in Claude's text.